**Q: Our Claude Desktop traffic to Claude Models on Google Cloud (Anthropic managed) goes through a proxy we run ourselves. Since updating, some turns in the Claude tab fail. Could the proxy be involved?**

It could. In Claude Desktop 19.39161.1 or later, a session in the Claude tab in **Manual** mode asks the inference provider to review Claude's shell commands and the sub-agents that Claude starts. If your proxy refuses requests that ask for this review, turns in the Claude tab can fail.

Configure the proxy to pass each request through unchanged. Switching the review off isn't a workaround, because no Claude Desktop setting does that, and it applies even where `autoModeEnabled` is `false`.